**Q: I assumed I'd have to put the memory beta flag into `betas` myself before `anthropic_beta_memory_stores` would work. Is that so?**

No. In the Anthropic Terraform provider (public beta), the `anthropic_beta_memory_stores` data source always sends `agent-memory-2026-07-22` in the `anthropic-beta` header, whether or not you set anything.

The data source's `betas` argument is an optional List of String for extra header values. What you list there is sent in addition to `agent-memory-2026-07-22` and in addition to the provider's own `betas`; it replaces neither. The header therefore draws on three places: the value that is always sent, the provider-level `betas`, and the `betas` on the data source. If you need no further values, leave the argument out.